Consider a coding assistant on the Claude API that delegates code review to a helper agent and exposes a tool that asks Claude to summarize a file. A safety classifier can decline the helper's request or the tool's request, and each needs its own arrangement for sending the request to a different model. The best practice here is to cover every request path with fallback, subagents and in-tool model calls included.